A construction project coordinator has written a status post that runs to one dense block, with five tasks buried in a sentence and a deadline nobody noticed. The slack-messaging skill in the partner-built Slack plugin (anthropics/knowledge-work-plugins) offers four pieces of structure advice that fit his post.

It suggests aiming for 1-3 short paragraphs, and considering a Canvas, a formatted document that can be created and shared in Slack, when the message is long. It says to separate distinct thoughts with blank lines, since walls of text are hard to read. Anything with 3+ items should be a bulleted list, not a run-on sentence. Names, dates, deadlines and action items go in `*bold*` so they stand out when scanning.

```
Permits are due *Friday*.

- Order steel
- Book the crane
- Confirm the inspection
```